How you installed the SDK can decide whether end-customer attribution on Claude on Amazon Bedrock (`bedrock-runtime`) takes manual work. The commands in the Bedrock SDK install instructions might have given you an earlier version. On such a version, the user profile ID has to be written into the request body by your own code, using `extra_body` or the equivalent option in your language. The field to add is `user_profile_id`.